**Skill checks to finish before the maintenance window**

Anyone able to commit to a Git repository used by a session can shape what the agent does, since version 0.20.0 of self-hosted Claude Managed Agents told agents to follow the skills stored there under `.claude/skills`. Review that list of committers. A second check concerns duplicates: compare the skills of each agent with those of its subagents, then remove or rename one of any two different skills that match. Otherwise no session can be created, because 0.20.0 required a unique skill `name`.